`output_config.effort`, the top-level effort setting of a Claude API request, becomes the level in force after on-demand compaction (beta `compact-2026-09-04`) removes the message that set a per-message effort level. A level set inside the summarized messages is not carried over by the `compaction` block. Turns run at the request's `output_config.effort` until some later message sets a level, and if the request has no such setting they run at the model's default.